A code reviewer is looking at a junior colleague's routine that saves session sound to a file. It writes whatever arrives without any checks, and he wants a safer pattern to recommend.

The "Raw Audio Capture" example for the Zoom Video SDK on Windows, in the Zoom plugin from Anthropic's knowledge-work-plugins repository, offers one. Its `AudioCapture` class opens the output `std::ofstream` with `std::ios::binary`. The `OnMixedAudio` method, which receives all participants' combined audio, returns if the data pointer is null, takes a `std::lock_guard<std::mutex>`, and writes the PCM buffer only when the file is open, the buffer is non-null and the length is greater than 0:

```cpp
m_outputFile.open(outputPath, std::ios::binary);  // in the constructor

if (!data) return;
std::lock_guard<std::mutex> lock(m_mutex);
char* buffer = data->GetBuffer();
unsigned int length = data->GetBufferLen();
if (m_outputFile.is_open() && buffer && length > 0) {
    m_outputFile.write(buffer, length);
}
```